**A bigger logo beside the same text isn't permitted**

Enlarging only the logo, recoloring the background or picking another typeface all fall outside the design rules. The logo's size compared with the words, the colors and the font must remain as specified. What a developer may do is resize the whole control or pick light or dark. These limits govern the Claude button for sign-in and Linked billing in Claude Platform OAuth, a prerelease Beta Service. It can change during the beta and might not suit production use.